**Why does Anthropic revisit its policies and terms at all? Did it give a reason when the consumer terms changed in 2024?**

It gave one in the Anthropic Privacy Center article "Terms of Service Updates", which covered the Consumer Terms of Service changes effective April 15, 2024. Anthropic stated there that it reviews its policies and terms to ensure it is providing the highest level of protection and clarity for its users.

Clarity featured in the changes themselves. Anthropic reorganized and simplified the terms, with some help from Claude, to make them easier to understand. It also clarified its terms on software updates and open source software, and it updated the definition of "Providers" to include its affiliates, licensors, distributors, and service providers.